Three test questions about sorting-line output came back fine, but the new containers at a recycling plant show no completed requests yet. The developer can't tell which set answered.

During a no-gap Docker Compose change to a Claude Enterprise MCP tunnel, two Compose projects run together and either one can take a call. The test therefore looks at the new project's proxy log, with that project's name stored in `NEW`:

```bash
docker compose -p "${NEW:?}" logs mcp-proxy
```

He keeps making tool calls from Claude until this log shows `request completed` with status `200` or `202`. He moves on to stopping the first project only if no call failed along the way. A failed call fails the check: he runs `docker compose -p "${NEW:?}" down` before trying again, and undoes or corrects the edit immediately.